Developers at an insurance company start messaging Tomasz, their gateway admin: whenever they pick `fable` in Claude Code, they get an error beginning `API Error: 400 model claude-fable-5 is not in the operator's model allowlist`. Last week he trimmed the catalog to a short approved list.

He did that by setting `auto_include_builtin_models: false` in the Claude apps gateway's `gateway.yaml`, which exposes only the models written in the `models` block. For developers signed in to the gateway, the `fable` alias resolves to the ID `claude-fable-5`, so the alias works only when the list contains an entry with that ID. His list has no Fable 5 entry, and every such message fails. The fix is to add an entry with `id: claude-fable-5` and an `upstream_model` map for his configured upstreams, while leaving `auto_include_builtin_models` off.